**Control inputs for an eval's runner and grader**

Control inputs are inputs with a known expected score, pushed through the whole runner and grader of a Claude app's eval to verify them end to end. Two are used. The oracle consists of the reference answers, or an input that must pass, and should score about 100%. The null consists of empty output or a constant answer, and should score about 0%.